# Self-test: is this `model` configuration valid?

These questions cover the `model` field in Claude Managed Agents, which is either a model ID string or an object with `id` and the optional `speed`, `effort` and `inference_geo`.

**1. An agent uses `{"id": "claude-opus-5-6", "effort": {"type": "high"}}`. Must `effort` be a string?**
No. The object form is accepted, and so is a plain level string: `low`, `medium`, `high`, `xhigh` or `max`.

**2. A session's `model` override, which applies to that one session, asks for `max`. Is a correctly spelled level always accepted?**
No. The override's `model` object is the right place to request a level for the session, but the call returns a 400 error if the chosen model doesn't support that level.

**3. What is wrong with this agent body?**

```json
{"name": "triage", "model": "claude-opus-5-6", "inference_geo": "us"}
```

The geography pin is in the wrong place. A top-level `inference_geo` is the Messages API convention. Managed Agents always nests it:

```json
{"name": "triage", "model": {"id": "claude-opus-5-6", "inference_geo": "us"}}
```

**4. Which values can the pin take, and can any model be pinned?**
`inference_geo` selects the geography serving the agent's model requests and takes `"us"` or `"global"`. On a model without support for geographic inference pinning, setting it returns a 400.

**5. Where does fast mode go?**
It goes in `speed`, inside the same object, as in `{"id": "claude-opus-5-5", "speed": "fast"}`. The setting is available only on models that have fast mode, and a bare model string has no place to hold it.